**Which tool calls may be answered with "running"?**

*Can any tool call on the Messages API be made async, and do I flag the tool somehow?*

Only calls to a custom tool that the request defines are eligible, such as your own `run_tests` entry in `tools` with a name, description and `input_schema`. There is no flag: the tool's definition stays the same. You make the call async by answering it first with a `tool_result` whose `status` is `"running"`, sending another `tool_result` for that call later, and declaring the wait tool (`wait_20261101`) in `tools`. The definition has to be in the request itself. A call whose tool the request no longer defines can't be async, so watch for this if your application changes `tools` during a conversation.